**`ANTHROPIC_WORKSPACE_ID` and its four companions on EKS**

`ANTHROPIC_WORKSPACE_ID` holds a `wrkspc_...` ID and is required when the federation rule covers multiple workspaces. It is one of five environment variables that an EKS pod sets on the projected-token path of Claude API Workload Identity Federation. The other four give the token file path, the federation rule ID, the organization ID and the service account ID.

```yaml
env:
  - name: ANTHROPIC_IDENTITY_TOKEN_FILE
    value: /var/run/secrets/anthropic.com/token
  - name: ANTHROPIC_FEDERATION_RULE_ID
    value: fdrl_...
  - name: ANTHROPIC_ORGANIZATION_ID
    value: 00000000-0000-0000-0000-000000000000
  - name: ANTHROPIC_SERVICE_ACCOUNT_ID
    value: svac_...
  - name: ANTHROPIC_WORKSPACE_ID
    value: wrkspc_...
```